An organization that has HIPAA readiness enabled cannot use one of the Claude API's beta features: webhook endpoints owned by the organization as opposed to a workspace. This feature is called organization webhook endpoints. For other organizations, Anthropic turns it on one organization at a time, and each request, for example to `GET /v1/organizations/webhooks/{webhook_endpoint_id}`, carries the beta header `anthropic-beta: webhooks-2026-10-07`.